Kwame's company uses Claude Platform on AWS. He found a teammate's command for retiring a project space, but it points at `api.anthropic.com` with a bearer key, and what he holds are AWS credentials.

On Claude Platform on AWS, Archive Workspace has its own form: a regional host and a request signed with AWS SigV4.

```bash
curl https://aws-external-anthropic.$AWS_REGION.api.aws/v1/organizations/workspaces/$WORKSPACE_ID/archive \
    -X POST \
    -H 'anthropic-version: 2026-10-21' \
    --aws-sigv4 "aws:amz:$AWS_REGION:aws-external-anthropic" \
    --user "$AWS_ACCESS_KEY_ID:$AWS_SECRET_ACCESS_KEY" \
    -H "x-amz-security-token: $AWS_SESSION_TOKEN" \
    -H "anthropic-workspace-id: $ANTHROPIC_AWS_WORKSPACE_ID"
```

The access key ID and secret go in `--user`, and the session token goes in `x-amz-security-token`. Two Workspace variables appear: `$WORKSPACE_ID` in the path names the Workspace to archive, while the `anthropic-workspace-id` header takes `$ANTHROPIC_AWS_WORKSPACE_ID`. Kwame sets both before running the command.